Bad settings produce two different outcomes in the Claude Agent SDK for TypeScript as of release 0.3.330. If `settings` is passed as a JSON string that cannot be parsed, `query()` fails with an error. If `settings` or a settings file at the user, project or local level fails validation and isn't applied, the app receives a `system/informational` warning, recognizable by its tag, `settings_not_in_effect`.